**Is `high` effort on Claude Sonnet 5.6 the same thing as `high` on Claude Sonnet 5.5? Hoping to change only the model name.**

Don't count on it. Effort, the `output_config.effort` setting that controls how many tokens Claude spends on a response, is calibrated differently on Claude Sonnet 5.6 than on Claude Sonnet 5.5. The same level name can therefore behave differently, and you should retest your level as part of the migration.

Check requests that set no effort at all, too. Claude Sonnet 5.6 defaults to `medium` in the Messages API, one level lower than earlier Sonnet models that support effort, which default to `high`. Start with `medium`, set it explicitly, and then test other levels on your own tasks.